Connection strings, migration grants, pool size, event polling, and credential encryption are all PostgreSQL matters on a self-hosted Claude Managed Agents server. A server that keeps its data in memory, which is the default, is outside the scope of those settings. The condition for every one of them is `store.backend: postgres`. That covers `store.database_url` and the three other connection strings, `store.migrate_grant_to`, `store.pool_max_conns`, `store.event_poll_interval`, and the encryption settings such as `store.credentials_encryption_key`. Among the database settings, `store.backend` alone is free of this condition.